**Q: I'm new to building agents with Claude. What did Anthropic add in late September 2025 to help with agents that run for a long time?**

Anthropic introduced two capabilities on September 29, 2025 for managing an agent's context on the Claude Developer Platform. The first, context editing, automatically clears stale tool calls and results out of the context window as token limits approach. The second, the memory tool, lets Claude keep information in files outside that window.

Both were presented alongside Claude Sonnet 4.5, which was Anthropic's latest model at the time. According to Anthropic, with Claude Sonnet 4.5 these capabilities let developers build agents that handle long-running tasks at higher performance, without hitting context limits or losing critical information.